The `usage` object holds the metrics in each row returned by `GET /v1/organizations/analytics/usage`, an endpoint of Claude Platform's beta Usage and Cost Analytics API:

```json
"usage": {
  "uncached_input_tokens": 1284500,
  "cache_creation": {
    "ephemeral_1h_input_tokens": 0,
    "ephemeral_5m_input_tokens": 215300
  },
  "cache_read_input_tokens": 3200000,
  "output_tokens": 891000,
  "total_tokens": 5590800,
  "server_tool_use": {
    "web_search_requests": 12
  },
  "requests": 4210
}
```

Beside it, the row has `starting_at`, `ending_at` and a `group` object. The `group` object lists dimensions such as `model`, `workspace_id`, `api_key_id`, `service_tier`, `actor`, `agent_id` and `session_id`, and each is `null` when the query didn't group by it.